HTTP 429 from the Claude API has the error type `rate_limit_error`, but the status code alone does not settle whether a retry is appropriate. One cause is sending too many requests, and that case is retryable. The other cause is a monthly spend cap, and a 429 of that kind is not retryable. Code that treats every 429 as safe to resend handles the spend-cap case incorrectly.